**My understanding is that Claude for PowerPoint has to finish one slide before it can touch the next. Is that how it works?**

That isn't the case as of the update Anthropic announced on December 16, 2026. Claude for PowerPoint, the add-in that builds decks in Microsoft PowerPoint, can work on several slides at the same time.

The first slide does have a special role. Claude uses the first one it builds as a style guide for the rest of the deck, so the remaining slides take their style from it. Anthropic presented this ability as part of its improvements to deck building, along with better adherence to company templates and better choice of charts for the data.